Suppose one of your tools makes its own model call while serving a Claude API request, and that inner call is refused. The outer request's backup models won't help, because their scope is a single request. Now suppose three backups are listed and the first refuses in a category excluded from server-side fallback: the second and third never run, and that refusal is the response. The same stop happens if the requested model itself refuses in an excluded category. Both limits apply to the `fallbacks` field of the server-side fallback beta.